A fallback run in the Claude for Manufacturing plugin is one where the artifact publish tools are absent or a call fails, so the page is delivered in the conversation instead of to the live dashboard. For such runs, `live-dashboard.md` tells skills never to say "updated," "published," "scheduled" or "shared." They are also told never to offer to publish the dashboard "later" or "once X is confirmed," because that promises a run nobody has scheduled.